At a six-person marketing agency, staff put software and travel on company cards, and the last few weeks of charges have not reached the books. The founder worries that her quarterly tax estimate will overstate profit.

The tax-season-organizer skill in Anthropic's Small Business plugin handles this when the cards are on Ramp. In quarterly mode Claude uses Ramp card spend by category for the expense side of the estimate. Anything not yet synced to the ledger is spend that the profit and loss report does not know about, so Claude names it as an adjustment rather than folding it in silently.

Ramp has a narrower job in year-end mode, which prepares the 1099 contractor list. Its vendor and bill records help confirm a payee list built from the ledger. In the skill's words, "Ramp is a cross-check, not the source of truth."